**The URL has the bundle ID before the credential ID, so I wrote `credentials.retrieve(bundle_id, credential_id)` for a Claude Tag bundle. Is that the correct argument order in Python?**

It isn't. For these beta methods, the Anthropic Python SDK puts the item's own ID first and makes `bundle_id` keyword-only, meaning it must be passed by name. That applies whenever a method acts on one credential, domain or target. The `create` and `list` methods differ: there, `bundle_id` is the first argument.

```python
bundles = client.beta.organization.claude_tag.bundles

bundles.credentials.retrieve(credential_id, bundle_id=bundle_id)
bundles.domains.delete(domain_id, bundle_id=bundle_id)

bundles.credentials.list(bundle_id)
bundles.targets.create(bundle_id, **params)
```